Helping to invent a new way for people to share ideas was the goal that three co-founders set for their company in 2020. Jon Noronha, Grant Lee and James Fox began by trying to improve the traditional presentation format. That first line of work bore some fruit, yet it did not feel compelling enough, according to Anthropic's customer story. The company they founded is Gamma, which later became an AI-powered presentation platform and a Claude customer.